Coaches in an amateur football league want a printable fixture list and an editable Word letter for parents, both produced by the league app's agent. On hosted Claude Managed Agents the developer would name the prebuilt `pdf` and `docx` skills. The league runs a self-hosted Claude Managed Agents server, however, and that server refuses the agent.

None of the four prebuilt skills (`docx`, `pdf`, `pptx`, and `xlsx`) is available on a self-hosted server, and an agent that names any of them is refused. The developer can still give the agent these abilities: take each skill's source from https://github.com/anthropics/skills, upload it to the server as a custom skill, and have the agent use that custom skill in place of the prebuilt name.